Keeping a Claude Managed Agents event stream (beta) flowing requires that the reader not pause for long jobs. If a C# loop executes a lengthy tool, or waits on a person's approval, in the same place where it reads events, it handles a single call at a time and reads nothing in the meantime. Giving each slow tool and each approval a task of its own lets the `await foreach` over `stream.Enumerate()` go on to the next session event.